A single engagement may need a different liability cap, a relationship-preserving tone, or English rather than Delaware governing law. In Anthropic's privacy-legal plugin (claude-for-legal repository), such departures from the practice-level playbook, valid for that one matter and no other, go under "Matter-specific overrides" in the matter-workspace skill's `matter.md` template. The background that explains the engagement has its own place in the same file: two to five sentences on the subject of the matter, its stakeholders, the stakes, and how it differs from the default playbook, written under the heading "Key facts".